In a screenwriting tool, a writer loads a full script and chats with Claude about it. Buttons produce a character list, a scene breakdown, or a props sheet, and each button sends a different JSON shape in the same conversation. The developer relies on prompt caching to reuse the long script between turns, and notices the cache stops helping whenever the writer switches buttons.

The shapes are set through JSON outputs, the structured outputs feature controlled by `output_config.format`. On the Claude API, changing `output_config.format` invalidates any prompt cache for that conversation thread.

To keep the cache useful, the format has to stay the same from turn to turn. One option is a single schema that serves all three buttons, with every key listed. Another is a separate thread per button, each holding one fixed format.